**Where peer data goes after each tool call**

Raw competitor data is put on disk as soon as each call returns. Closing prices go to `prices.csv` (ticker, date, close, source), and reported earnings go to `peer-eps.csv` (ticker, period, diluted_eps, source). Capitalizations land in `peer-market-caps.csv` (ticker, market_cap, retrieval_date, source), while analyst estimates fill `consensus-eps.csv` (ticker, period, consensus_mean_eps, num_estimates, source). A sample market cap row reads:

```
DUK,98300000000,2026-02-19,get_capitalization_from_identifiers(identifier='DUK',capitalization='market_cap')
```

All four live in `/tmp/earnings-preview/` and are defined by Phase 3 of `earnings-preview-single`, an S&P Global plugin skill in anthropics/financial-services.